Nine Claude models share the feature that governs whether reasoning returned from a previous turn stays usable. They are Claude Haiku 5.5, Sonnet 5.5, Sonnet 5.6, Opus 5.5, Opus 5.6, Fable 5.1, Mythos 5.1, Fable 5.2, and Mythos 5.2. Check the platform along with the model, because coverage varies: Microsoft Foundry (hosted on Azure) has only four of them, whereas Microsoft Foundry (hosted on Anthropic) has all nine. The feature is called preserved thinking.